**Delete the old thinking, keep the new**

Picture a Claude API conversation on `claude-sonnet-5-6` in which thinking blocks 1 and 2 are dropped on every request while blocks 3 and 4, produced after the change, are kept. Take 1 and 2 out of the history and leave 3 and 4. If no other change has been made, the conversation now passes with `prefix_mismatch_behavior` set to `"error"`. That is how you stop sending the beta value that was discarding those blocks, `"drop_block"` (header `thinking-binding-controls-2026-08-01`).